For a demo video of an online shop, a Python developer wants an on-screen caption naming each step that Claude Opus 5.6 takes on the site. The caption code searches the call's parameters for a verb and finds none.

The verb is one level up. The demo uses the Claude API's browser use tool, declared as `{"type": "browser_toolset_20260801"}`, which lets Claude drive a browser that the application runs. The toolset is made of member tools, one per kind of action, and each call is a `tool_use` block with these parts:

- `name` is the member tool, such as `navigate`, `left_click`, `type` or `screenshot`. This is the action to perform.
- `input` holds only that member tool's parameters.
- `"toolset_name": "browser"` marks the block as a browser call.

The caption should come from `name`, and a hand-written executor chooses what to run from the same field.